Security Center, the Claude Enterprise page that shows where an organization's security settings stand, is located on the web at Organization settings > Security posture. Three groups can open it: Owners, the Primary Owner, and members whose custom role includes Security posture access. For a member, access depends on that permission being part of the custom role.